**Why `amount` is a string in a Managed Agents budget**

`amount`, the field within `max_list_cost` that sizes a Claude Managed Agents (beta) session budget, is typed as a string so that float rounding is never applied to the cap. The string must contain a whole number of US cents greater than zero and must not have leading zeros. `"500"` is valid and means $5. A decimal form such as `"25.00"` is rejected.